**Q: My Asana task search stops at 100 results and I can't find an offset to fetch the next page. How do I get the rest?**

The search endpoint has no offset to find. According to the asana-api skill's endpoint reference in anthropics/claude-tag-plugins, the Asana REST API's premium-only search, `GET /workspaces/{workspace_gid}/tasks/search`, has no offset pagination and returns at most 100 results in an unstable order. The reference says to page manually by sorting on `created_at` and adding the `created_at.before` filter. The sort is set with the `sort_by` parameter:

```
sort_by=created_at
```